The Commercial Terms of Service and the Data Processing Addendum hold Anthropic's data use terms, and those terms govern calls to Claude made through Microsoft Foundry. They apply under both Foundry hosting options, Hosted on Azure and Hosted on Anthropic. Microsoft's terms apply to the customer's use of Foundry as well, so both companies' terms are in force together. One exception exists: a customer whose negotiated agreement with Anthropic covers Foundry consults that agreement in place of the two standard documents. Both documents are published under https://www.anthropic.com/legal.